Before any acquirer is named, a buyer search needs a picture of the company for sale. That picture covers what the business does, its sector and its business model, along with revenue, EBITDA and growth profile. It also includes key assets and capabilities such as IP, customer relationships, geographic footprint and team, plus the expected valuation range. The seller's wishes count as well: a strategic or a financial buyer, management continuity and timeline. Collecting these items is the first step of the buyer-list skill in Anthropic's Investment Banking plugin, found in anthropics/financial-services.